The nCino MCP, a connector that lets administrators manage nCino configuration through Claude, authenticates with the user's own nCino identity. The mechanism is OAuth 2.0, used with dynamic client registration and PKCE. These authentication details are given in the connector's listing in the Claude marketplace, where it is described as built on the open Model Context Protocol (MCP).